Before adding a strategy-testing tool to Claude, a cautious shop owner has two worries: whether it might place real orders with her money, and where the charges would appear. The listing for TextToQuant, a Claude marketplace plugin that backtests trading strategies on real market data, answers both. It states: "Research and education only: nothing is traded and nothing is sold inside Claude." Describing a strategy and running a backtest therefore produces a report and places no trade inside Claude. As for cost, runs bill from the same plan and credits as her TextToQuant account, so a run that she starts from Claude draws on that account's plan and credits.